Explore-plan-code-commit, test-driven development and visual iteration are three specific workflows that Anthropic's CLAUDE.md guide (November 25, 2025) suggests a team might define for Claude Code. Each is paired with a type of task. Explore-plan-code-commit suits features, test-driven development suits algorithmic work, and visual iteration suits UI changes. The team records them in CLAUDE.md, the file that supplies Claude with project-specific context in every conversation.